**Claude won't open a file whose label isn't on the list**

A refusal of a file or email with no blocked Microsoft Purview label has a few possible causes. The label may be impossible to determine, so look for encryption, password protection, or damage in the file, and confirm the required SharePoint and Purview settings are turned on. The item may be from OneNote, Loop, or Whiteboard, which are refused whenever at least one label is listed. The request may be to replace a file's content, which fails if Microsoft reports any label. Each follows from sensitivity label blocking, Claude's Enterprise plan beta.